Marcus checks trucking companies on his iPhone when he is away from his desk and in a browser when he is back at the office, using FlitIQ in both places. His team has started working in Claude, and he has a practical worry: if he asks about a carrier there, will the answer come from different records than the ones his apps show?

The marketplace listing for FlitIQ — FMCSA Carrier Intelligence addresses this. It is an MCP plugin, and it gives Claude access to the same data that the FlitIQ web and iOS apps use. A lookup made in a Claude conversation therefore draws on the data Marcus already relies on in the browser and on his phone. He reaches it through the plugin's tools, such as `flitiq_search_carrier` and `flitiq_get_safety`, provided that he holds a FlitIQ Pro or Team subscription.